To play it safe, the developer of a karaoke-playlist builder on Claude Platform copies all organization activity into a local file each night, in case the reporting interface is ever disabled. She wonders what would really be lost if a teammate switched it off for a week.

That interface is the Compliance API, and its Activity Feed holds two kinds of records that fare differently while it is off.

Access Transparency events survive. These `anthropic_access` events show that someone at Anthropic viewed your data. She can't read them while the Compliance API is off, but Anthropic keeps recording them, and they become readable once it is back on.

The organization's other activity does not survive. It isn't recorded while the Compliance API is off and can't be recovered later, so her nightly copy would have nothing to fetch for that week. Leaving the Compliance API on avoids the gap.